Advertisers who want to build, edit or report on campaigns from inside Claude can do so across seven platforms with one marketplace plugin. Those platforms are Amazon Ads, ChatGPT Ads, Google Ads, LinkedIn Ads, Meta Ads (Facebook and Instagram), Microsoft Ads (Bing) and TikTok Ads. Claude reaches them through Windsor.ai, the company that made the plugin, which is named Windsor.ai for Paid Media.